# How to Prepare for a Project with Claude Using the AI Fluency Framework

Claude Academy's course "AI Fluency: Framework Foundations" recommends two pieces of preparation before you begin executing a project with Claude.

## 1. Reread your project plan

Open the plan you wrote for the project, which in the course is created in Lesson 5. Look over its delegation decisions, meaning your choices about which tasks would benefit from human expertise, which from AI capabilities and which from collaboration between the two. A quick review is enough. You are free to revise the plan in light of what you have learned since writing it.

## 2. Plan your Description with Claude

Description is the framework's term for communicating what you need. Start a conversation with Claude, explain the project you will work on together, and talk through three sets of questions before any task begins.

- **What should Claude produce?** This is Product Description. For each task, name the specific outputs and settle their format, style, length and level of detail.
- **How should Claude go about it?** This is Process Description. Say how each task should be approached, and mention any methods, frameworks or steps that you want followed.
- **How should Claude behave as a collaborator?** This is Performance Description. Decide whether you want it concise or detailed, challenging or supportive, focused on ideas or on analysis.

An opening message for a workshop project might read: "We are planning a half-day photography workshop. I need a one-page agenda in table form. Start from the learning goals and build the sessions from them. Keep your replies short and challenge weak ideas."

Discussing these questions with Claude sets clear expectations for the collaboration before execution starts.